**I ran `claude rm` on a session and it said "removed". My conversation still exists somewhere, doesn't it?**

It does. Claude Code 2.1.323 changed the wording of `claude rm` and of the agents view so that they say a session is removed from the list, not deleted. The help text for `claude rm` now spells out the consequence: the conversation is kept, and `claude --resume` lists it. To find the session you removed, run:

```bash
claude --resume
```

The conversation should appear there even though the session is gone from the list you removed it from.